The head of application security at a regional bank has a scanner dashboard that looks clean, and that bothers him. He suspects real flaws are sitting in the code, unseen by the tools his team already runs, and he asks whether any large organization has found what its scanners overlooked.

Anthropic published one such account on October 6, 2026, in an article titled "How Comcast and Booz Allen use Claude Mythos to find exploit chains and secure their codebases." According to Anthropic, security teams at Comcast and Booz Allen used Claude Mythos-class models through Project Glasswing. With those models they found, validated, and fixed vulnerabilities that their existing scanners had missed, and the work included finding exploit chains in their codebases.

For the bank's security lead, the relevant points are that the findings were validated and fixed, and that access came through Project Glasswing.